Adding instructions to a skill before Claude reads it, even a skill supplied by an MCP server, is something a Claude Code mod (a plugin whose code runs inside Claude Code) does with a `skill.prompt` hook. By default, a user's mod doesn't run that hook where the built-in guard, Claude Code's policy mod, loads. Showing custom text above a question Claude asks the user relies on `ui.render{component=AskUserQuestion}`. Replacing a tool result's text before storage relies on `session.append`, which can't touch rows containing an MCP server's skill or rows the guard passes over.